**Which Claude models enforce the history-editing rule no matter what account is calling? I maintain a library that many teams use.**

Four of them: Claude Opus 5.6, Claude Sonnet 5.6, Claude Fable 5.2 and Claude Mythos 5.2. On these models, the history-editing enforcement associated with thinking block binding applies to every account, so your library should assume it is active for all of its users once they select one of them.

Keep the enforcement distinct from the thinking block-binding controls, `thinking.block_binding` and `input_transformations`. Those controls are a beta that a request opts into with `thinking-binding-controls-2026-08-01`. The enforcement follows its own rule, and on these four models that rule makes no exception by account.